At an insurance brokerage, the firewall blocks outbound traffic by default. A developer deploying a connection between Claude and private quoting tools has to file a change request that lists every destination and port.

MCP tunnels on Claude Platform, a research preview on the Claude API for reaching private Model Context Protocol (MCP) servers, need these outbound paths:

| Component | Destination | Port and protocol | When |
| --- | --- | --- | --- |
| Setup component | `api.anthropic.com` | 443 TCP | Provisioning and token rotation |
| cloudflared (Cloudflare's tunnel connector) | Tunnel edge: `198.41.192.0/19`, `2606:4700:a0::/44` | 7844, both TCP and UDP | Runtime |
| Proxy (Anthropic's routing component) | The brokerage's upstream MCP servers | As configured | Runtime |

A request that opens only port 443 would miss the runtime path, because cloudflared uses port 7844. Access to `api.anthropic.com` is also needed after the first install, whenever tokens are rotated.